**Moving from Sonnet 4.6 to Sonnet 5 drops one prefix**

Swapping `jp.anthropic.claude-sonnet-4-6` for a Claude Sonnet 5 ID on Amazon Bedrock takes more than editing the version. Anthropic lists `anthropic.claude-sonnet-5` with `global`, `us`, `eu` and `au`, and without `jp`, though AWS's model cards can reflect prefixes added since. The complete set of five routing prefixes, `jp` included, is listed for Claude Sonnet 4.6 (`anthropic.claude-sonnet-4-6`), Claude Haiku 5.5 (`anthropic.claude-haiku-5-5`) and Claude Haiku 4.5 (`anthropic.claude-haiku-4-5-20251001-v1:0`).